**Two reasons for null diagnostics in a Claude API response**

Request-level information about prompt-cache divergence is not always present in a Claude Messages API response. If the request never included `diagnostics`, the response value is `null`. If the request did include it and the API detected no divergence, the value is `null` as well. A null result therefore has to be read together with what the request sent. The response field in question is the `Message` object's `diagnostics`.